**A lost cache partway through a conversation**

A Claude API conversation that had been reusing its cached prompt prefix can lose that cache when the application switches the enforced response format between turns. The input that was cached is then uncached again, which lengthens the wait for the first token. A mid-conversation change to the structured outputs format is the cause of this prompt cache invalidation.